`/init` is the Claude Code command that Anthropic's AI-native SDLC playbook (Louis Claxton, August 21, 2026) recommends as the first step in creating a CLAUDE.md, the file of project context Claude reads at the start of every session. Run in the repo, the command has Claude generate a starting file from what it finds there. The playbook then says to cut that draft down to what a new joiner would need on day one: the build, test and lint commands, the conventions that matter, and the things Claude keeps getting wrong.

```
/init
```